`state_changes` is the field of a `browser_state` block (the tab report in results for the Claude API's browser use tool) that describes a call's side effects. It carries download events, plus one `tab_opened` entry for each tab the call opened that is still open when the call completes:

```json
"state_changes": [{ "type": "tab_opened", "tab_id": "tab-3" }]
```

The `tab_id` in a `tab_opened` entry must also appear in the block's `tabs` inventory. When a call has no side effects to report, leave the field out, because an empty array is rejected.